Members of a climbing gym chat with a training planner, written in Go, and many return to the same thread all season. As part of moving to Claude Opus 5.6, the developer has rewritten the standing instructions and revised the definitions of two functions the model can call. His deploy script would push both edits into every open thread at once.

Those edits touch the `system` and `tools` fields of the Messages API, which the Go and C# SDKs spell `System` and `Tools` (Ruby uses `system_` for the first). When a Claude Opus 5.6 migration step changes either field, the place to apply it is new conversations.

The script should therefore attach the revised `System` and `Tools` values only to threads created after the deploy. Applying them to a thread that is already running is possible, but he might need to drop the blocks that fail.